Claude serves as a preliminary legal assistant for Anthropic employees, the company says. Staff use it to review terms of service, understand contract changes and draft compliance responses for internal review, instead of routing every question through legal teams. According to Anthropic, this significantly reduces ticket volume to legal departments and lets legal teams focus on complex negotiations.